**More access in one Workspace without changing the organization role**

A teammate may need Admin permissions in particular Workspaces of the Claude Console while remaining a User for the organization as a whole. Workspace roles make this possible, because they can add permissions on top of what the person already has. The starting point that they add to is the organization-level role, which acts as the baseline.